# Worked example: checking Claude Code variables against a version

An engineer maintains a self-hosted runner with Claude Code v2.1.300 installed and wants four behavior changes. Each environment variable has a minimum version, so the engineer compares them one at a time.

**Stop re-reading mTLS files after connection failures.** Claude Code normally reads its mutual TLS client certificate and key again when an API request hits a connection-level error, such as a reset connection or a failed TLS handshake. `CLAUDE_CODE_DISABLE_MTLS_RELOAD_ON_STALE_CONNECTION=1` ends that and needs v2.1.232, so v2.1.300 qualifies. The trade-off is that rotated files load only when settings are next applied or at the next startup.

**Stop automatic model switches.** `CLAUDE_CODE_DISABLE_MODEL_ACCESS_FALLBACK=1` keeps Claude Code from moving to a model of its own choosing after the provider refuses the session's model. The minimum is v2.1.285, which is also met. On Amazon Bedrock and Google Cloud's Agent Platform, fallback during the startup model checks still happens.

**Keep a looped cross-certificate.** One server's private CA needs a system store cross-certificate from a set whose members certify each other in a loop, and Claude Code drops those. `CLAUDE_CODE_DISABLE_LOOPED_CROSS_CERT_DROP=1` stops the drop but requires v2.1.316.

**Share the session ID with nested runs.** In the self-hosted runner's environment, `CLAUDE_CODE_DISABLE_NESTED_SESSION_ID=1` makes a `claude -p` run that starts inside a session use that session's ID and transcript instead of its own. It requires v2.1.317.

Version v2.1.300 satisfies two of the four requirements. After an upgrade to v2.1.317 or later, all four are met:

```bash
export CLAUDE_CODE_DISABLE_MTLS_RELOAD_ON_STALE_CONNECTION=1
export CLAUDE_CODE_DISABLE_MODEL_ACCESS_FALLBACK=1
export CLAUDE_CODE_DISABLE_LOOPED_CROSS_CERT_DROP=1
export CLAUDE_CODE_DISABLE_NESTED_SESSION_ID=1
```